**Setting the update track and a starting shortcut for the whole fleet**

Priya manages laptops for an architecture firm. She wants to choose centrally which update track Claude Desktop follows, and she is tired of emailing new hires which keyboard shortcut to set for Quick Entry.

Claude Desktop's managed configuration covers both. Version v3.1623.0 (2026-10-20) added `releaseChannel`, an enum described as "Release channel" with the values `stable` and `staggered`, and `quickEntryDefaultShortcut`, a string described as "Default Quick Entry shortcut". Those are the MDM key names, used for plist or registry deployment. For a local file or bootstrap remote configuration, the two settings sit in different JSON groups:

```json
{
  "autoUpdate": {
    "releaseChannel": "<stable|staggered>"
  },
  "workspace": {
    "quickEntryDefaultShortcut": "<string>"
  }
}
```

Priya replaces each placeholder with her value. Both keys first shipped in v3.1623.0, so she checks that her devices run that release or a later one.